**We might move from the Claude API to AWS next quarter. Would we lose threshold compaction?**

No. Threshold compaction, the automatic summarization of older context at a token threshold, is available on the AWS options as well as on the Claude API. These platforms offer it:

- Claude API
- Amazon Bedrock
- Amazon Bedrock (bedrock-runtime)
- Claude Platform on AWS
- Claude Models on Google Cloud (Anthropic managed)
- Claude Models on Google Cloud (Google managed)
- Microsoft Foundry

The status is beta on every one of them, including the Claude API you use today, so the move would not change the feature's maturity level in either direction.